Whether a user can have Claude send a file to a particular connected app, or save a file from it, turns on a step taken by the connector's developer: adding file support. Directory connectors that have received this support from their developers are the ones that work with Claude's connector file transfers, as announced in the changelog entry "Transfer files with connectors".